`/debug`, a slash command in Anthropic's knowledge-work engineering plugin, runs a structured debugging session. The session has four steps: reproduce, isolate, diagnose and fix. The user starts it by typing a description of the problem after the command, and the command helps them think through the issue systematically. An example call:

```
/debug Users are getting 500 errors on the checkout page
```